**Claude Academy course: Introduction to Model Context Protocol**

"Introduction to Model Context Protocol" is a Claude Academy course that takes 1 hour and includes 1 quiz. It teaches how to build Model Context Protocol (MCP) servers and clients from scratch with the Python SDK. The intended audience is engineers who want to integrate Claude with external tools and services without writing lots of boilerplate integration code.